**How complete does a deferred tool's entry have to be? I hoped a bare name would do for the obscure ones, since tool search loads them later anyway.**

A bare name isn't enough. With the Claude API's tool search tool, discovered tools are loaded from the definitions in your request's `tools` array. A search result contains `tool_reference` blocks that point to tools by name, and the API expands each into its definition. If a reference points to a tool that isn't in the array, you get a 400 error for the missing tool definition. Give every tool that could be discovered a complete entry:

```json
{
  "name": "my_tool",
  "description": "Full description here",
  "input_schema": { "type": "object" },
  "defer_loading": true
}
```